**Q: Our retry policy re-uploads the whole conversation whenever a stream cuts out. With Messages API message threads, is that still the right first move?**

Try something smaller first. Message threads are a beta (header `message-threads-2026-08-12` on every request) in which a continue request carries only the new messages plus the previous response's `id`. When a streamed continue request drops before `message_stop`, send that same continue request again, unchanged.

The full upload is your second step. If the retry fails with a 400 whose error code is `thread_already_continued` or `thread_continue_in_flight`, replay: send the entire conversation from your own copy in a new create request, with `system`, `tools` and `"thread": {"type": "create"}`. This is one reason your code keeps its own history even while the server holds the thread.